Covered, tight, or short by a specific dollar amount on a specific date: one of these three answers is meant to be the first line an owner reads after the payroll cash forecast. What happens next depends on it. A shortfall is shown to the owner, and chasing invoices in Step 2 begins only after an explicit "see what we can collect." Comfortable coverage prompts a question about skipping collections and heading to the run. These instructions to Claude come from plan-payroll, part of Anthropic's Small Business plugin.